After moving a real-estate listing writer from the Claude API to Claude Models on Google Cloud (Anthropic managed), a developer gets a question from a brokerage: can the brokerage hold its own safety data? She suspects the move has narrowed her model options.

It has not. Enterprise Frontier Safeguards (EFS) keeps an eligible customer's safety data in a bucket that she or the brokerage holds. For customer traffic on Claude Models on Google Cloud (Anthropic managed), EFS is in beta on the Messages API, and the model list matches the Claude API's exactly: Claude Haiku 5.5 and 4.5; Claude Sonnet 5.6, 5.5, 5 and 4.6; Claude Opus 5.6, 5.5, 5, 4.8, 4.7, 4.6 and 4.5; and Claude Fable 5.2, 5.1 and 5.

Her company needs Anthropic's approval to offer EFS. The main setup steps target Claude Platform, so she follows the setup for other platforms instead.